Priya, an operations manager, is drawing up a list of Claude projects that seem to have gone quiet. She sorts by the last-changed date and finds one near the bottom that a colleague insists was busy yesterday.

The date she used is `updated_at` in the Claude Compliance API's project details, the project's last update timestamp in date-time format. Its behavior depends on `is_coordinated`, the boolean that is true when a project's conversations are remote sessions instead of chats. When `is_coordinated` is true, `updated_at` moves only when the project's own record changes. A message in one of its sessions does not move it.

Her colleague can therefore be right. For a coordinated project, an old `updated_at` shows that the record itself is unchanged, while messages may still be arriving in its sessions.